While reviewing a submission, a security analyst named Kwame found a skill file telling the agent to run a package with `npx` and `@latest`. The unpinned-package check had said nothing about it, and he suspected a bug.

This is deliberate. The static pin check in the scan-plugins action (anthropics/claude-plugins-community) looks at MCP servers declared in `.mcp.json` and in `plugin.json` `mcpServers`, flagging those that launch registry-resolved code at session start. Package invocations inside `skills/`, `commands/` or `agents/` markdown are out of scope for it. The action's README gives the reason: those invocations run agent-invoked and permission-gated, which is a different trust shape from a session-start auto-launch. Kwame should not expect a pin-check warning for the skill file, whatever version spec it uses.